**My `except anthropic.RateLimitError` block for Claude fast mode only fires after a delay. How do I make it trigger right away?**

The Anthropic Python SDK is retrying the `429` first, up to two times by default, and waiting on `retry-after` before each try. Set `max_retries` to `0` on the initial `speed="fast"` request to skip that:

```python
client = anthropic.Anthropic()
params = {
    "model": "claude-opus-5-5",
    "max_tokens": 1024,
    "messages": [{"role": "user", "content": "Explain this stack trace"}],
}

try:
    message = client.with_options(max_retries=0).messages.create(speed="fast", **params)
except anthropic.RateLimitError:
    message = client.messages.create(**params)  # standard speed
```

There is a side effect. Zero retries also disables retries for other transient errors, such as overloaded and internal server errors. The snippet above doesn't handle those on the fast attempt, so add code that resends the request after them. The fallback also misses the prompt cache.